**How does the server match my MCP client's answers to its questions?**

*The server asked for two things at once through `inputRequests`. I'm on Model Context Protocol 2026-07-28 and unsure whether order matters or whether I need some ID.*

Matching is by key. The client answers with `InputResponses`, a map of client responses to server-initiated requests. Its keys correspond to the keys in the `InputRequests` map the server sent, and each value is the client's result for that request. If the server labeled its requests `github_login` and `capital_of_france`, your map uses those same two keys, with the elicitation result under the first and the sampling result under the second. The identifiers are assigned by the server, so your client reuses them and doesn't make up its own.